Claude's memory takes no effort from the user: it fills in as the user works, with Claude taking notes and bringing them into later chats while memory is turned on. The trade-off is that Claude chooses what goes in. For that reason the user needs to read the memory from time to time, which can be done, along with editing, in the memory section of Settings.